**Using AWS credentials to remove a user profile**

AWS credentials, a region and a workspace ID are what curl uses to remove a user profile on Claude Platform on AWS. The access key ID and secret key drive SigV4 request signing, while the session token and the workspace ID each go in their own header. The URL includes the region:

```bash
curl https://aws-external-anthropic.$AWS_REGION.api.aws/v1/user_profiles/$USER_PROFILE_ID \
    -X DELETE \
    -H 'anthropic-version: 2026-10-21' \
    --aws-sigv4 "aws:amz:$AWS_REGION:aws-external-anthropic" \
    --user "$AWS_ACCESS_KEY_ID:$AWS_SECRET_ACCESS_KEY" \
    -H "x-amz-security-token: $AWS_SESSION_TOKEN" \
    -H "anthropic-workspace-id: $ANTHROPIC_AWS_WORKSPACE_ID"
```

The ID in `$USER_PROFILE_ID` should be out of use beforehand. This is the AWS form of the Claude API's beta Delete User Profile call.